**A tool server that fails only on new laptops**

Each time Chidi hands out a fresh laptop, one managed tool server fails to connect at first launch. It starts with `npx`, which downloads packages on its first run, so he has been running the command manually beforehand to warm it up.

The cause was the startup timeout. For third-party (3P) deployments, Claude Desktop v1.19367.0 (2026-07-07) raised the default startup timeout for managed local (stdio) MCP servers from 10 to 120 seconds. MCP is the Model Context Protocol that these tool servers use. The change fixed connection failures when a server command such as `uvx` or `npx` downloads packages on first run. The release also added a `startupTimeoutSec` option. Updating gives Chidi the 120-second default, and he can set `startupTimeoutSec` on that server if it needs a different limit.